Trying out a model, or checking how an API feature behaves, does not have to wait until code has been written. Anthropic's changelog tells Claude Console users, "You can try a model or an API feature before you write any code." The Console tool that makes this possible is Playground, known as Workbench before Anthropic renamed it.